# Design note: the output schema of `get_alerts` in a Ruby MCP server

The `get_alerts` tool in the example Model Context Protocol (MCP) weather server, written with the Ruby MCP SDK, returns active weather alerts for a US state. Three decisions shape its output schema.

```ruby
output_schema(
  properties: {
    alerts: {
      type: "array",
      description: "Active alerts, empty if there are none",
      items: {
        type: "object",
        properties: {
          event: { type: "string", description: "The kind of weather event" },
          area: { type: "string", description: "The area the alert covers" },
          severity: { type: "string", description: "How severe the event is" },
          description: { type: "string", description: "What is happening" },
          instructions: { type: "string", description: "What people in the area should do" }
        },
        required: ["event", "area", "severity", "description", "instructions"]
      }
    }
  },
  required: ["alerts"]
)
```

**Fields carry explanations.** An output schema lets a client know in advance what shape of data will come back. The `description` entries add the meaning of each field for anyone reading the schema.

**The list sits inside an object.** The natural result is a list, but clients on protocol version 2025-11-25 or earlier accept nothing except an object at the top level of an output schema. The tool therefore returns `{ alerts: [...] }`, whose one required property is `alerts`.

**All five item fields are required strings.** The National Weather Service may omit values, so the tool supplies a substitute for each:

| Output field | Read from | Fallback |
|---|---|---|
| `event` | `event` | "Unknown" |
| `area` | `areaDesc` | "Unknown" |
| `severity` | `severity` | "Unknown" |
| `description` | `description` | "No description available" |
| `instructions` | `instruction` | "No specific instructions provided" |

A tool that declares an output schema must return structured content that conforms to it, and these fallbacks keep an incomplete alert within the schema.